**How do I switch on thinking between tool calls? Messages API and Managed Agents.**

Claude's thinking between tool calls is called interleaved thinking, and it comes with adaptive thinking, the mode in which Claude determines when more thought is needed. The two products handle it slightly differently:

- **Messages API:** interleaved thinking is on by default as part of adaptive thinking.
- **Managed Agents:** it is always on, because Managed Agents sets adaptive thinking itself.

With adaptive thinking, then, you have nothing extra to enable in either product. The exceptions are Claude Opus 4.5 and Claude Haiku 4.5, which interleave only through the deprecated extended thinking together with the beta, whose header is `interleaved-thinking-2025-05-14`.